An integration that only needs Claude to run shell commands and edit files, with identical behavior across all supported models, is covered by `code_execution_20250825`. Some integrations need more from the Claude API's code execution tool: sandbox code that calls the request's other tools (programmatic tool calling), or REPL state that persists. Both capabilities arrive with `code_execution_20260120`, so that version or a later one is the right choice, on models other than Claude Haiku 4.5, which lacks both features.